**If CREparser Deal Review gives me a number, how do I know where it got it?**

According to its Claude marketplace listing, every figure in a CREparser Deal Review review links to its origin: either the highlighted passage in a document or the spreadsheet cells it came from. A figure drawn from the text of a lease or loan agreement points to the highlighted passage, while a figure taken from an Excel rent roll points to the relevant cells. That linking is why the listing describes the connector's output as "cited reviews" of rent rolls, T12 operating statements, offering memoranda, loans and leases.